The clinical-trial-protocol-skill, published in the anthropics/life-sciences repository, has a short rule for a step that fails during its full workflow of Steps 0 through 5. It tells Claude to ask the user whether to retry the step or to exit. It also tells Claude to save the current state, so that the workflow can be resumed later.